`streamingTransporter` is a request option in the Anthropic PHP SDK that supplies a streaming-capable PSR-18 HTTP client. It matters because streaming from the Claude API requires a client that returns the response body incrementally. A client that buffers the body makes the `foreach` loop over a `createStream()` result yield every event at once, after the response completes. Installing Guzzle is the other remedy, since the SDK configures Guzzle for streaming automatically when it is the discovered PSR-18 client.